**Billed for a response with empty or partial JSON**

A Claude API structured outputs request can be charged even though it returned no complete JSON. The response's `content` may hold nothing, the JSON may break off partway, or no JSON may appear, and billing still applies. One cause is that the output failed to match the request's schema, which models later than Claude 5.5 can report with the stop reason `schema_enforcement_failed`.